Raúl supports three offices whose Microsoft tenants sit in different clouds: one in standard GCC, one in GCC High and one in DoD. He copied a single outbound allowlist to all three, and only the first office can get Claude to reach its mail.

The Microsoft 365 connector in Claude Desktop calls Microsoft from each member's device, and the hosts it needs over outbound HTTPS differ by Azure cloud:

| Azure cloud | Sign-in host | Microsoft Graph host |
| - | - | - |
| Commercial and GCC | `login.microsoftonline.com` | `graph.microsoft.com` |
| US Government GCC-High | `login.microsoftonline.us` | `graph.microsoft.us` |
| US Government DoD | `login.microsoftonline.us` | `dod-graph.microsoft.us` |

Raúl's list held only the `.com` pair. The GCC High and DoD offices share the sign-in host `login.microsoftonline.us`, but each has its own Graph host, so he writes a separate rule for each office.